**`anthropic-cmek-client-us` service account**

`anthropic-cmek-client-us@gcp-anthropic-cmek-clients.iam.gserviceaccount.com` is the Anthropic service account that receives access to a customer's Google Cloud KMS key under customer-managed encryption keys (CMEK) for Claude. It is the value entered under **New principals** in the Google Cloud console, and the one that follows `serviceAccount:` in the gcloud `--member` flag. No other address should be used, and in particular never one that arrives by email or chat.